Students in a debate practice app spar with Claude Mythos 5.1 over dozens of rounds. The developer estimates remaining room by adding up only the visible arguments, and that estimate falls further below the reported input with each round.

The gap is earlier reasoning. With thinking enabled on the Claude API, Claude Mythos 5.1 keeps the thinking blocks of previous assistant turns by default, and they occupy the context window just as other input tokens do. The same default holds for Claude Mythos Preview, Claude Mythos 5 and Claude Mythos 5.2, and for Claude Fable 5, Claude Fable 5.1 and Claude Fable 5.2, so switching among these models would not change it.

The developer can track the real figure through the `usage` field of each response instead of measuring visible text. If old reasoning is not worth its space, thinking block clearing overrides the default.